A correctly signed bearer token can still be the wrong token. If it was issued for some other service, such as `api.other-service.com`, an MCP server has to turn it away. Nor may the server take a token it received and hand it on to an upstream service: to call another service it either relies on its own credentials or performs a token exchange. The auth reference in Anthropic's mcp-server-dev plugin names these two rules as RFC 8707 audience validation, which the spec makes a MUST, and the explicit ban on token passthrough.